**The task prompt as a control on memory use**

The task prompt in the Claude Cookbook's combined demo (March 20, 2026) directed how the research agent used the Claude API memory tool, which stores notes in `/memories` across sessions. It asked for two batches of reading, a note after each batch before moving on, and a comparative summary saved for future sessions. These excerpts come from the prompt string in the Python call:

```
Work in two batches, recording a note after each batch before moving on.
```

```
Save a comparative
summary to /memories so future sessions can build on it. Finish with a
detailed synthesis.
```